To see how a file that a member uploaded to a chat or project was labeled for sensitivity, an organization can look in the Compliance API Activity Feed, read through `GET /v1/compliance/activities`. For both chat uploads and project uploads, the feed shows the labels on the file. These are Microsoft Purview sensitivity labels, abbreviated as MIP labels.